**Q: We run on Claude Platform on AWS. Do I still post vault credentials to api.anthropic.com, and where does the region go?**

No, Claude Platform on AWS has its own host, and the AWS region is built into the hostname. To create a Managed Agents vault credential (a beta feature, enabled with `anthropic-beta: managed-agents-2026-04-01`), send a POST request to:

```
https://aws-external-anthropic.$AWS_REGION.api.aws/v1/vaults/$VAULT_ID/credentials
```

Replace `$AWS_REGION` with your region and `$VAULT_ID` with the ID of the vault that should hold the credential. The path after the host, `/v1/vaults/$VAULT_ID/credentials`, matches the path used on the Claude API at `api.anthropic.com`. The AWS request example is signed with AWS SigV4 and names the workspace in the `anthropic-workspace-id` header.